# Pull request description: move tool configuration into an MCPToolset

**What this changes.** Our Messages API requests use the MCP connector, the beta feature that connects Claude to remote Model Context Protocol (MCP) servers. They still send the deprecated beta header `mcp-client-2025-04-04`. This pull request makes two edits:

1. The beta header becomes `mcp-client-2025-11-20`.
2. The `tool_configuration` block leaves the MCP server definition. Its content is now an MCPToolset object in the `tools` array.

**Removed from the server entry**

```json
"tool_configuration": {
  "enabled": true,
  "allowed_tools": ["tool1", "tool2"]
}
```

**Added to the request**

```json
"tools": [
  {
    "type": "mcp_toolset",
    "mcp_server_name": "example-mcp",
    "default_config": { "enabled": false },
    "configs": {
      "tool1": { "enabled": true },
      "tool2": { "enabled": true }
    }
  }
]
```

The server entry in `mcp_servers` keeps its `type`, `url`, `name` and `authorization_token`. The toolset's `mcp_server_name` matches the server's `name`.

**Why the new shape looks this way.** An allowlist is written by disabling tools in `default_config` and enabling chosen ones in `configs`, so `tool1` and `tool2` remain the only tools enabled. The MCPToolset pattern offers more flexibility than the deprecated version: besides allowlisting, it supports denylisting unwanted tools and configuring each tool on its own.

**Retention note.** A reviewer asked how connector traffic is stored. The MCP connector is outside zero data retention (ZDR) arrangements. Tool definitions, execution results and other data exchanged with MCP servers are kept according to Anthropic's standard data retention policy.

**Review focus.** Please confirm that the header and the request body change together, and that no server definition still contains `tool_configuration`.